A Google Kubernetes Engine (GKE) cluster is ready for self-hosted Claude Managed Agents when it runs Kubernetes 1.30 or newer and has the Agent Sandbox add-on, a GKE Sandbox node pool, and either Dataplane V2 or Calico. Those GKE features meet three general requirements. The add-on supplies the Agent Sandbox controller, the node pool supplies nodes running gVisor, and Dataplane V2 or Calico supplies NetworkPolicy enforcement. Outside GKE the procedure stays the same, but expect different cluster prerequisites and changes to a few Helm chart values.